`validate_query` is a custom Pydantic validator shown in the example server of Anthropic's mcp-builder Python guide (`skills/mcp-builder/reference/python_mcp_server.md` in `anthropics/skills`). It belongs to the `UserSearchInput` model and checks the `query` field. Two decorators are stacked on it, with `@field_validator('query')` above `@classmethod`. An empty result from `v.strip()` raises a `ValueError`; any other value is returned with surrounding whitespace removed.

```python
@field_validator('query')
@classmethod
def validate_query(cls, v: str) -> str:
    if not v.strip():
        raise ValueError("Query cannot be empty or whitespace only")
    return v.strip()
```